**Q: First rollback for me. What should be stopped or saved before I actually bring the old release of self-hosted Claude Managed Agents back up?**

Schedule an outage, because a redeploy needs one. Stop your clients first, and give running sessions the chance to finish if they can. After that, shut down any workers that you started yourself.

Check the version that you're returning to as well. With 0.16.x or earlier, sessions can lose their files when the old release starts, so copy everything that you need beforehand. Recovering those files is possible only on Docker Compose, so a Kubernetes deployment depends on the copies that you make in advance.